Nadia's monitoring job at a robotics startup is meant to warn her when a Plugin collection stops updating from Git. It treats anything other than success as a failure, so it fires every night for collections that have no repository at all.

The field she reads is `sync_status`, returned for each plugin marketplace by List Plugin Marketplaces (`GET /v1/organizations/plugin_marketplaces`). It gives the outcome of the most recent synchronization: `success`, `in_progress`, `failed_content`, `failed_transient`, `failed_auth` or `failed_limits`, with any value not yet named returned as stored. It is null until a synchronization is first attempted, which makes it always null for a `manual` marketplace, where Plugins are uploaded.

Nadia's job should stop counting null and `in_progress` as failures. The endpoint belongs to the Plugins API, which serves Claude Enterprise organizations only, except those with HIPAA readiness enabled.